A university lab manager had a cost comparison prepared in the spring and is about to paste the Amazon figures into a funding request in the autumn. He asks whether those numbers still hold.

If the comparison came from Migration to AWS, a no-cost plugin in the Claude plugin marketplace on claude.com, its listing carries a relevant warning: "AWS pricing is based on current published pricing and may vary over time." The plugin estimates and compares Amazon Web Services (AWS) services and pricing using the prices AWS publishes, so an estimate reflects published pricing at the time it was made, and those prices can change afterward. The spring figures may therefore differ from autumn prices. To get a fresh estimate for a Google Cloud project, he can point the plugin at the Terraform (`.tf`) files and prompt: "Estimate the cost of moving our Google Cloud setup to AWS".